**A failed request or a switch to an older model**

If Claude Code can't use its default model, what happens next depends on the provider. On one provider the request either fails or Claude Code moves to an older model, and that provider is Microsoft Foundry. Amazon Bedrock and Google Cloud's Agent Platform handle the same situation with a notice after a startup check and a fallback to an earlier version of the default model.